**How to remove an admin from a Claude Enterprise organization**

When the person being offboarded from a Claude Enterprise organization is an admin, an automated workflow can't finish the job through an API call. Admin removal is not something the Admin API permits for this organization type. The step is carried out on the web at https://claude.ai/admin-settings, the page for claude.ai organization settings, so build it into the process as a separate task.